The Blocked List endpoints of Zoom Phone cover five operations, each with its own granular OAuth scope in the reference file of the Zoom plugin for Claude (anthropics/knowledge-work-plugins). Every scope takes an `:admin` suffix, as below, or a `:master` suffix:

```
Create a blocked list      phone:write:blocked_list:admin
Get blocked list details   phone:read:blocked_list:admin
List blocked lists         phone:read:list_blocked_lists:admin
Update a blocked list      phone:update:blocked_list:admin
Delete a blocked list      phone:delete:blocked_list:admin
```